**Code review: collecting every Managed Agents session**

*Change under review:* a port of a Python reporting script to Go. The script gathers all sessions from Claude Managed Agents (beta). The Python original is short:

```python
for session in client.beta.sessions.list():
    print(session)
```

**Comment 1: the Go port reads only one page.** The Python loop is complete, because in the Python and TypeScript SDKs the list result is itself the auto-paginating iterator. It keeps following the `next_page` cursor, the opaque pointer to the next batch of results. The port calls `client.Beta.Sessions.List` and loops over what comes back. Outside Python and TypeScript, iterating the plain list result yields a single page. Every Anthropic SDK does have an auto-paginating iterator, but Go and the others expose it through a separate method, so please switch to that. If you page by hand instead, continue until `next_page` is `null`.

**Comment 2: the planned "go back" option cannot use the iterator.** SDK auto-pagination runs forward only. For sessions, take `prev_page` from the response and pass it as the `page` parameter in your own call.

**Comment 3: the handling of HTTP 429 duplicates the SDK.** Paging through many sessions makes many requests, and exceeding a Managed Agents rate limit produces a 429 with the error type `rate_limit_error`. That response carries a `retry-after` header stating how many seconds to wait. The Anthropic SDK already reads the header and retries automatically, so the fixed sleep added in the port for that purpose can go.